`ANTHROPIC_ENVIRONMENT_KEY` is the line in `.env` that holds the environment key in the NVIDIA OpenShell self-hosted sandbox quickstart for Claude Managed Agents, found in anthropics/claude-quickstarts. The user mints the key in the Console: Environments, then `quickstart-self-hosted-sandbox-openshell-env`, then Keys. Next the user copies the example file, uncomments the `ANTHROPIC_ENVIRONMENT_KEY=` line and pastes the key after it.

```sh
cp .env.example .env
```

The quickstart's `openshell-sandbox` setup skill, which guides Claude through the installation, describes this as the one step Claude cannot do for the user.